**Q: Projects are on the BAA-covered list for Claude Enterprise, so any project I can open in our organization is covered. Correct?**

Not quite. Projects in Claude Enterprise are covered as Eligible Services under Anthropic's Business Associate Agreement (BAA), but that applies to projects in chat only, and under versions of the BAA accepted after 12/2/25. Projects in other products are not covered, even if they are accessible in your organization, so being able to open one tells you nothing about its coverage. Chat projects also depend on the basic setup: your Primary Owner must have activated HIPAA compliance under "Data and privacy" in the organization settings and accepted the BAA.